A consultant setting up Claude Enterprise for a client with two organizations finished login configuration for the first, then planned to switch on automatic account creation for both that afternoon. She had the order wrong for the second one. Each Claude Enterprise organization, meaning each boundary around members, groups, settings, and data, needs its single sign-on (SSO) configuration in place before provisioning turns on. That holds for both provisioning paths: just-in-time (JIT), which creates a member at first sign-in, and directory sync (SCIM), which pushes members and group memberships from the directory ahead of time. Both run through the identity provider. Since settings in one organization don't apply in another, she configured SSO for the second organization before enabling its provisioning.